Carmen ran `/autofix-pr` in Claude Code on a pull request and got a bare exit-code line that told her nothing about what had failed. Claude Code 2.1.273 (September 15, 2026) improved two of the command's messages. When `gh pr view` failed, `/autofix-pr` showed gh's own error, such as a sign-in, SAML or rate limit problem, in place of the generic exit-code line. It also stated why GitHub webhook delivery couldn't be set up for the PR, for example because no GitHub account was linked, where it had previously shown a generic warning. On 2.1.273, Carmen could rerun `/autofix-pr` and act on the specific reason it printed.